Tomasz builds an internal tool on the Claude Code SDK. His colleagues keep asking how close they are to their usage ceiling and when it resets, and he wants the tool to show them.

Claude Code 2.1.45 added two types to the SDK for this: `SDKRateLimitInfo` and `SDKRateLimitEvent`. They enable SDK consumers, meaning programs like his, to receive rate limit status updates, including utilization, reset times and overage information.

His team also keeps plugin choices in a shared folder that they attach with the `--add-dir` flag. The same release added support for reading `enabledPlugins` and `extraKnownMarketplaces` from `--add-dir` directories, so those two entries are picked up from the attached folder.